**How to publish an approved catalog of MCP servers in Claude Code**

In an approved catalog, users add the MCP servers they want from a list you publish, and Claude Code blocks others through the `allowedMcpServers` allowlist.

1. **List each local server by command.** Write a `serverCommand` entry as one array with the command first and its arguments after it. Claude Code checks the array against the command and arguments in the stdio server's configuration.
2. **List each remote server by URL.** The path is optional in a `serverUrl` entry: `https://mcp.example.com` allows every path on that domain, on port 443 only, just as `https://mcp.example.com/*` does.
3. **Decide how to handle per-user paths.** Claude Code expands `${VAR}` and `${VAR:-default}` in the entry and in the server's configured value before matching, so `["${HOME}/bin/server"]` matches a `.mcp.json` server written with that reference or with the full path. For Windows machines, reference a variable set there, such as `${USERPROFILE}`. Such an entry depends on the launching shell's value, so prefer literals where enforcement matters.
4. **Lock the list** by setting `allowManagedMcpServersOnly` in the same managed settings source.

```json
{
  "allowedMcpServers": [
    { "serverCommand": ["npx", "-y", "@modelcontextprotocol/server-filesystem", "."] },
    { "serverUrl": "https://mcp.example.com" }
  ],
  "allowManagedMcpServersOnly": true
}
```

5. **Account for what the allowlist doesn't reach.** Certain servers skip the check, including every `managedMcpServers` entry and some built-in servers such as `ide`. The list doesn't filter claude.ai connectors in the desktop app's local and SSH sessions. In cloud sessions a connector can have a different URL, which your `serverUrl` entry may not match.